# How to Size a Binary-Endpoint Trial with the Clinical Trial Protocol Skill

A binary endpoint is a proportion, such as a treatment success rate. These steps describe the user's part in Step 4 of the clinical-trial-protocol skill from Anthropic's `anthropics/life-sciences` repository.

**1. Give the two proportions.** Provide the expected control-group proportion and the expected treatment-group proportion as numbers from 0 to 1, for example 0.60 and 0.75. The control value becomes `--p1` and the treatment value becomes `--p2`.

**2. Name the design.** Superiority is the default, and keeping it counts as your answer. If that answer differs from the design in Section 4 (Study Design) of the protocol, the skill tells Claude to point out the difference so that you can fix whichever is wrong. The calculator is not run for a non-inferiority design named in either place.

**3. Accept or change the optional parameters.** Without custom values, alpha is 0.05, power is 0.80 and dropout is 0.15.

**4. Wait for the run.** Claude is told to show a notice and then run a command of this form:

```bash
python scripts/sample_size_calculator.py \
  --type binary \
  --p1 0.60 \
  --p2 0.75 \
  --alpha 0.05 \
  --power 0.80 \
  --dropout 0.15 \
  --design superiority \
  --output waypoints/02_sample_size_calculation.json
```

**5. Read the results.** After a successful run, the report lists `n_per_arm` (sample size per arm), `n_total` (total before adjustment) and `adjusted_n_total` (total adjusted for dropout). The last of these is the final enrollment target, and the results are incorporated into Section 9.2 (Sample Size Determination).